**`add` and `list` on `client.organization().workspaces().members()`**

In the Anthropic Rust SDK, `client.organization().workspaces().members()` has two methods that use the path `/v1/organizations/workspaces/{workspace_id}/members`. The `add` method takes `MemberAddParams`, sends `POST`, and puts a member into the workspace; awaiting it returns a `WorkspaceMember`. The `list` method takes `MemberListParams`, sends `GET`, and returns the workspace's members as `Page<WorkspaceMember>`. Neither request has a user ID in its path.

```rust
// params: MemberAddParams; awaiting returns WorkspaceMember
client.organization().workspaces().members().add(params).await
```